One entry point leads to two sets of directions. After an admin clicks **Open Verification Portal** in the Claude Console, a company on AWS uses "Accept the terms on Claude Platform on AWS", while a company on Google Cloud uses "Accept the terms on Claude Models on Google Cloud (Anthropic managed)". In either case the person doing it acts as an admin. This is the terms-acceptance step, the first step of Enterprise Frontier Safeguards (EFS) setup on these platforms.